A backend developer is designing a table that mirrors which Claude integrations her company has barred employees from requesting. She added a `block_id` column as the primary key, then found nothing in the API response to fill it with.

In the Connectors API of the Claude API, the object she is storing is a Connector Request Block, or `BetaConnectorRequestBlock`. It stops the organization's members from asking for one directory connector. It has no ID of its own and is addressed by `directory_connector.id`, the ID of the connector's directory listing, prefixed `mcpd_`.

She can drop `block_id` and key the table on `directory_connector.id`. The same value goes in the path when setting a block with `POST /v1/organizations/connector_request_blocks/{directory_connector_id}`. The Connectors API is in beta, for Claude Enterprise organizations only, and unavailable to those with HIPAA readiness enabled.